**One website sign-in for tasks and Code sessions**

In Claude Desktop on third-party (3P), a sign-in made in the built-in browser during a Code session can carry over to tasks, and a sign-in from a task can carry over to Code. The saved sign-ins and cookies also survive quitting the app. Code sessions behave this way by default from version 20.10192.0, apart from HIPAA-ready organizations on the Enterprise Admin Console. The control sits in the **Browser** pane's menu: **Keep cookies**, set to **Shared**.